Nadia tests an MCP server from her terminal and wants one connection to survive across several commands. She assumes that some background service must be launched first, and she spends ten minutes looking for a start command to put at the top of her script.

She can drop that search. mcpdo, a command-line tool of the MCP Inspector (v2), keeps connections open between commands by handing them to a background daemon named `mcpdod`. The daemon starts automatically the first time a command needs it, whether that is `mcpdo connect` or any command against a connection. No separate "start the daemon" step exists to opt into.

Her script can simply begin with `mcpdo connect`. She should know that doing so leaves a long-lived process behind, one that holds live connections and is guarded by a token and same-user file permissions.